Suppose a university research lab syncs its roster from the campus identity provider into its Claude Console organization. The lab director is listed upstream simply as "faculty", and an outside collaborator who administers the organization is not listed at all.

A script that copies members and roles from another system, whether an identity provider or an HR system, can do damage here if its credential is able to manage admins through the Admin API. It can take away the director's admin role or remove the collaborator altogether.

Before the first run, the developer checks how the script treats admins and which credential it holds. An access token from an admin's `ant` CLI sign-in can manage admins, and so can an API key under the exception for API keys (with an admin account linked, for personal or service account keys). A token from a federation rule with the `org:admin` scope cannot.